**Federated connections and Body parameter credentials on self-hosted runners**

If your Claude Tag setup relies on federated connections or on credentials of the **Body parameter** type, expect Claude to be unable to use them once a session's requests pass through a proxy in your own network. The restriction is a credential-type limit of the self-hosted Agent Proxy, the public beta component that checks requests from self-hosted Claude Code sessions with Anthropic and then attaches the credential your organization saved for the host.